**Q: Our Conditional Access policy only allows compliant devices. The laptops are all managed, so any sign-in method should pass, shouldn't it?**

Not necessarily. When Conditional Access requires a compliant or managed device, sign-in to the Claude for Government Microsoft 365 connector must carry a device-identity claim. Brokered sign-in, which uses the operating system's account picker, provides that claim directly. Browser sign-in provides it only when the browser itself is integrated with device identity, such as Microsoft Edge signed in with the work account on an Entra-joined Windows device, or a macOS browser with the Enterprise SSO integration deployed.

Claude Desktop falls back to browser sign-in automatically when the broker is unavailable, so the browser's setup matters on those devices.